**Why the API and the Security posture page can disagree**

A control that the Security posture page displays as Passed can come back as `failed` from `GET /v1/compliance/organizations/{organization_id}/security_posture` in the Claude Compliance API. The cause is an attestation that the endpoint does not return. The other possible results are `passed` (accepted risks in effect count, on automatic and manual controls alike), `not_attested` (a manual control lacking an attestation in effect) and `descriptive` (unrated, including inapplicable or unreadable controls). Clients should treat any new, unrecognized result as not passed. This overall result derives from `status` and sits in the `rating` field.